After a deep, many-agent audit of her ticket-resale marketplace, Ingrid only wants a short recap. Her workaround has been to start a new conversation and paste the findings in.

Anthropic's Python orchestration mode example for the Claude API handles this in one session. Orchestration mode is a session-level switch that makes the model (`claude-opus-5-6` here) fan substantive work out to parallel subagents by default. The entry point flips it between turns:

```python
agent = ModeAgent(MODEL)
print(agent.turn(task))
agent.set_mode(False)
print(agent.turn("Briefly summarize what you found above, no fan-out needed."))
```

`ModeAgent`, the example's own loop class, starts with the mode on, so the first turn can fan out. `set_mode(False)` queues an exit notice, delivered as a mid-conversation system message after the next user turn; these messages need a model and platform that support them. The example's bash commands run unsandboxed, so Ingrid should use an environment she is comfortable exposing.